Market researchers who run interviews and focus groups can streamline their qualitative research process with a Civicom-developed product that uses Claude through the Claude Platform. That product is Quillit. In the profile attached to Anthropic's case study about it, the industry is given as professional services, the company size as small and the location as North America.